# Questions and answers: updating organization resources in the Claude API

**Which HTTP method updates an API key, external key config, federation issuer or federation rule?**
All four update endpoints in the Claude API's beta reference use `POST`, sent to the path that ends in the resource's ID.

```
POST /v1/organizations/api_keys/{api_key_id}
POST /v1/organizations/external_keys/{external_key_id}
POST /v1/organizations/federation_issuers/{federation_issuer_id}
POST /v1/organizations/federation_rules/{federation_rule_id}
```

In order, these are Update API Key, Update External Key, Update Federation Issuer and Update Federation Rule.

**Must an update to an external key config resend every field?**
No. Update External Key partially updates the config, and fields left out of the request keep their current values.

**How can a federation issuer or rule be read before it is changed?**
Send `GET` to the same path that the update uses. `GET /v1/organizations/federation_issuers/{federation_issuer_id}` retrieves one issuer, and `GET /v1/organizations/federation_rules/{federation_rule_id}` retrieves one rule.

**Is there a separate endpoint for archiving an issuer or a rule?**
Yes. Each has its own archive endpoint, also a `POST`, formed by adding `/archive` after the ID:

```
POST /v1/organizations/federation_issuers/{federation_issuer_id}/archive
POST /v1/organizations/federation_rules/{federation_rule_id}/archive
```

**What credential do the issuer and rule calls need?**
Getting, updating and archiving a federation issuer or a federation rule all require an OAuth access token with the `org:admin` scope. An Admin API key won't be accepted for them.